A QA tester named Hannah notices that after she leaves a video room in her team's Mac app and enters again, each event is handled twice. The team also has a deployment update coming.

The Video SDK macOS runbook in the partner-built Zoom plugin for Claude addresses both matters in its check on cleanup and upgrade posture. For a Zoom Video SDK app on macOS, it says to leave or end the session and release helper and client resources. It also says to remove listeners, and gives the reason: doing so avoids duplicate callbacks on rejoin, which matches what Hannah sees.

For the update, the runbook says to re-check SDK version compatibility before deployment updates. Her bug report can ask the developers to confirm listener removal, resource release and the version check.